Inconsistent or incomplete metadata, along with a heavy cost in time, was the result of tagging thousands of images and videos by hand each month. The content came from clients including major enterprises and brands, and each item needed tags and organization so that people could search for it. Anthropic's case study presents this as the challenge that Wedia Group, a provider of digital asset management (DAM) solutions, faced before integrating Claude.